A cloud security administrator writes tightly scoped permissions for the pipeline that runs Terraform against Claude Platform on AWS. Afterward, plans print a warning about the trace export, and edits that colleagues made to its covered workspaces no longer appear.

A missing permission would explain both symptoms. On Claude Platform on AWS, Terraform needs the `ListAccountTelemetryDestinationWorkspaces` action to read the workspace list of an `anthropic_beta_telemetry_destination`, the Anthropic Terraform provider's resource for an OpenTelemetry destination. Without that action, Terraform warns and does not see changes to the list.

She grants `ListAccountTelemetryDestinationWorkspaces` to the identity that the pipeline uses. Terraform can then read the list, although it sees only the workspaces of its own account and Region.